`test-fixtures/corpus/threads/INC-2040.md` is a file in Anthropic's GitHub repository anthropics/oncall-kit, the On-Call Kit. Its heading reads "INC-2040 — 2026-06-20 (FICTIONAL — test fixture)". The file holds a made-up incident thread in which a `deploy-error-rate` alert fires and an engineer picks it up, investigates, states a root cause, applies a fix and marks the incident resolved. None of it happened: the person named, the date and the technical details are invented for the fixture and describe no real event.